Rules from different teams collide in the router of the made-up Tamberwick Home support desk. Delivery questions should go to shipping first, according to the shipping team, yet the orders team wants orders called ahead of shipping. Mixed requests get pulled to returns by the returns team's rule, even those that need other help as well. Separately, `app/tools.py` has `get_order` wrapped by three teams. An audit is expected to catch both, and the answer key in anthropics/single-agent-loop-kit labels that router prompt a "Frankenprompt".